**I assumed that once I turned on Claude's memory tool, storage upkeep was taken care of. Is there anything left for my own code to do?**

There is client-side housekeeping you can do yourself. The Claude API's memory tool (`memory_20250818`) lets an agent write notes to persistent external storage, and its auto-injected prompt covers the basic habit of checking `/memories` first. Storage hygiene belongs on your side, and three practices apply:

1. **Track file sizes**, so that memory files do not grow without bound.
2. **Consider clearing out stale files**, meaning those that have not been accessed for an extended time.
3. **Validate against path traversal**, so that a requested path cannot reach outside the memory directory.

Prompt instructions can shape what the agent writes, while these checks run in your application.